**Q: The baseline table in the claude-cookbooks knowledge graph evaluation README came from an older model than the one the script uses now, didn't it?**

Yes. The expected baseline for the knowledge graph extraction evaluation in Anthropic's claude-cookbooks repository was recorded with `claude-haiku-4-5` and the extraction prompt from the guide. The script `eval_extraction.py` now defaults to `claude-haiku-5-5`, so the published precision, recall and F1 ranges describe a different model from the current default. The README says to re-run the script to refresh the numbers. From the repository root, with dependencies installed and `ANTHROPIC_API_KEY` set in `.env`, the command is:

```bash
uv run python capabilities/knowledge_graph/evaluation/eval_extraction.py
```